**Same grid whichever report you build**

Choosing the lite report builder over the full one makes no difference to the cross-round score grid in `/claude-api hillclimb`, the eval-driven loop for improving a Claude-powered app. Each builder computes it the same way from the `results.jsonl` files, and the eval runner never writes it, so drift is ruled out. Reading along a row shows one case's mean primary-metric score round after round, and reading down a column shows all cases within a single round. The grid is saved as `trajectory/scores.tsv`.